The session container in Claude Managed Agents (beta) is shared, along with its files, by every thread of a dynamic workflow run. Each thread has its own conversation history, but a file written by one agent is available to the others. This matters for agents that are meant to judge independently. Their prompts have to keep them away from each other's files, and a review of the workflow should flag any such prompt that does not.